A sketch, a screenshot or a written description is enough of a starting point for Claude to build an interactive prototype of an interface. The person who asked for it can keep refining the result and pass it on to their team. This work can happen in any conversation with Claude or in the dedicated space at claude.ai/design, and Anthropic calls the product Claude Design.